**Writing a cost calculator that covers several Claude models. Can I use one multiplier for prompt cache reads?**

No, store the multiplier per model. A cache read is priced as a percentage of the model's base input price, and that percentage varies. Claude Opus 4.6 charges 10%. The rate is 5% on Claude Opus 5.6, Claude Opus 5.5, Claude Sonnet 5.6, and Claude Sonnet 5.5. It falls to 2.5% on Claude Fable 5.2, Claude Fable 5.1, Claude Mythos 5.2, and Claude Mythos 5.1. For test cases, 10% of the $5 input price on Claude Opus 4.6 is $0.50 per million tokens, 5% of $4 on Claude Opus 5.6 is $0.20, and 2.5% of $8 on Claude Fable 5.2 is also $0.20.